**Q: Customers keep asking me why the bigger order is cheaper per piece. Does a quote from Claude for Manufacturing give me anything to point to?**

It does. The quote-build skill shows the per-unit price at each quantity break, meaning each quantity the customer asked to have priced, with the setup contribution visible. Setup is the one-time cost of preparing a machine for the job, and it is the same cost divided by more units as the order grows. Displaying its share has two stated purposes: the customer can see why 1,000 pieces are cheaper per piece than 100, and the estimator can defend the spread between the prices.